**I want to block images and PDFs by URL for our self-hosted Claude Managed Agents server only. Will flipping that setting touch our other apps?**

It will if they share the organization. The setting that turns off images and PDFs by URL lives in the Claude Console, and it applies to every application in the organization where it's changed, not only to your server. An organization admin has to make the change, and the right place is the organization that your server's Developer API key belongs to. Before asking the admin, find out whether other applications in that organization send images or PDFs by URL, because they fall under the setting as well.